A city's waste-collection routing agent on Claude Mythos 5.2 writes a warning whenever the start of a request differs from the start of the previous one. The app also summarizes long sessions on purpose, so intended and accidental changes look identical, and dispatchers have begun ignoring the warnings.

The comparison is useful because Claude Mythos 5.2 has preserved thinking: the Claude API checks each `thinking` block against its prefix, meaning the `system` prompt, `tools` and earlier messages, and a client edit there loses reasoning or fails the request. Compaction, which replaces older history with a summary, is the one sanctioned boundary where that prefix legitimately changes.

The agent's logs should name it as such, with an explicit compaction entry at that point in the conversation. A prefix change without that entry is then the one to investigate, for example a re-rendered system prompt or a trimmed tool result.